Opening the gate at a self-storage facility lets a vehicle in, so the developer wants each of the agent's gate requests checked before the motor moves.

The gate operation is a custom tool in Claude Managed Agents (beta, header `managed-agents-2026-04-01`): Claude requests it and the facility's code carries it out. Setting its `permission_policy` to `{"type": "auto"}` has the server check every call:

```json
{
  "type": "custom",
  "name": "gate_open",
  "description": "Open the vehicle gate at a storage site",
  "input_schema": {
    "type": "object",
    "properties": {
      "site": {"type": "string", "description": "Site name"}
    },
    "required": ["site"]
  },
  "permission_policy": {"type": "auto"}
}
```

The field is `permissionPolicy` in the Java and PHP SDKs and `PermissionPolicy` in C# and Go. Execution still happens in the facility's application, so the gate handler has its own duty: it should run only the calls that are allowed.